An agency team lead, Marcus, is writing an onboarding note for new hires. He wants to state exactly which platforms have their own dedicated help inside the shopping plugin that the team added to Claude.

The Windsor.ai for Shopping Feeds plugin includes six skills, each tied to one platform and each working through Windsor.ai:

- `facebook-ads` for Meta Ads
- `google-ads` for Google Ads
- `google-analytics-4` for Google Analytics 4
- `google-merchant-center` for Google Merchant Center
- `google-search-console` for Google Search Console
- `microsoft-ads` for Microsoft Advertising (Bing Ads)

Marcus can also record what each one is described as doing. The three ad skills analyze and manage their platforms, the Merchant Center skill analyzes and updates products, and the Google Analytics 4 and Search Console skills analyze data.